**What counts as a passing test before I stop one install of a Claude Enterprise MCP tunnel, and who runs it?**

A real tool call made by a member of your organization. The member opens their connector settings in claude.ai, finds the connector, clicks **Connect** to sign in, and then asks Claude to use one of the connector's tools. The test passes when the `mcp-proxy` log of an install that is staying shows `request completed` with status `200` or `202`. Since any connected tunnel client can receive a request, the call may land on the departing install, so repeat until a remaining one logs it. Read that log using the remaining install's own cluster context, name and directory. The sole reason to skip the test is that calls already fail on every install.